Five explanatory fields appear on each Claude Security finding. "What Claude found" describes the finding and why it matters, and it can include a diagram of the attack path. "How to fix" gives guidance on resolving it. "Evidence" lists the files and line ranges Claude cites, grouped by repository, with the branch and commit that were scanned. "How the attack works" covers how an attacker would reach and exploit the issue. "Why Claude believes it" is Claude's assessment of the exploit scenario, its preconditions, and the impact. Claude Security is in beta on Enterprise plans.